**I built a plugin in Claude and my coworkers keep asking for it. What are my options for getting it to them?**

If you're on a Claude Team or Enterprise plan and you created or uploaded the plugin, you have two routes inside your organization. The first is to share it yourself with specific people you name, using **Share**. The second is to publish it to your organization's library with **Publish to org**, and there an Owner of the organization decides who can find and install it. Pick sharing when you know exactly which colleagues need the plugin. Publishing is the route when the plugin should be able to reach the whole organization.